"Input tokens times one number, output tokens times another" is the whole formula in the quote calculator of a subtitle-translation startup. It ignores jobs that can be submitted in bulk and the long style guide repeated in every request, and the founder wonders where the rates for those cases are published.

They are part of the full Claude price list on the Pricing page, https://platform.claude.com/docs/en/about-claude/pricing, which includes batch discounts and prompt caching rates.

For the startup's model, the legacy Claude Opus 4.8, base prices per million tokens (MTok) are $5 input and $25 output. The Batch API takes 50% off input and output. A 5m cache write costs $6.25 / MTok, a 1h cache write $10 / MTok, and a cache read $0.50 / MTok. Cache reads are priced differently from model to model, so the calculator needs each model's own rate from the Pricing page.